Owen's bookshop and café rings up sales on Square. Several greeting cards show a stock of zero even though the rack is full, and he worries about being told to reorder them. With Square, the inventory-planner skill in Anthropic's Small Business plugin takes sales from transactions and stock from the item catalog inventory counts. The skill describes the data as the same shape as Shopify's under different names. It also warns that Square inventory tracking is often partially enabled, so some items have counts and others do not. For that reason, the skill checks which items actually have counts before treating a zero as a zero, and Owen's cards would go through that check first.